An address that works from your terminal is not always usable from a session's worker container. With the quickstart stack for self-hosted Claude Managed Agents, clients on the machine that runs the stack call `http://127.0.0.1:8400`, yet that address does not qualify for a container running one session in production. Find an address for the server that is reachable from within the container, and supply it to the container in `ANTHROPIC_BASE_URL`.